Different key types, different places to create them and different roles in charge: these mark the split between Anthropic's two product analytics APIs. An organization admin working in the Claude Console makes a Console Admin API key, and that key is for the Claude Code Analytics API. A primary owner working in claude.ai makes an Analytics API key, the credential for the Claude Enterprise Analytics API. The choice follows the product being managed, either the Claude Platform or Claude Enterprise. Sharing a listing under the Admin API reference does not make them one API.